After a merger, a freight-tracking company finds that its engineering teams reach Claude through Amazon, Google and Microsoft clouds, and that they prefer different models. The platform lead wants one shared agent that runs shell commands and asks whether any team would be left out.

The feature is the bash tool, a client tool with which Claude requests commands that the company's application executes. It is available on all models through the Messages API, on each of these platforms:

- Claude API
- Amazon Bedrock
- Amazon Bedrock (bedrock-runtime)
- Claude Platform on AWS
- Claude Models on Google Cloud (Anthropic managed)
- Claude Models on Google Cloud (Google managed)
- Microsoft Foundry

Every team is therefore covered. The current tool version is `bash_20250124`, declared with the name `bash`. On any of these platforms, the application owns the shell session and returns each command's output in a `tool_result` block.